Marek's organization requires that Atlassian tokens carry scopes. He still wants Claude working with the company's Atlassian Cloud issues and pages, and he'd like to decide which channels get access before anything goes live.

Claude Tag handles this through the Atlassian gateway, `api.atlassian.com`, instead of the **Jira & Confluence** entry. Atlassian accepts tokens with scopes, including service account tokens, only at that gateway and not at a site's hostname, so the entry can't use them. Marek adds the gateway as a custom connector inside a new bundle, created under **Organization settings > Claude Tag > Bundles**. A bundle holds the connector and has a list of places, meaning workspaces or channels, where it applies. A new bundle applies nowhere until he adds places to it, so no channel can use the token until he chooses where it applies.